A backend developer named Tobiah is wrapping a call to the Claude API in a small helper function so his colleagues can look up a role's details. He is deciding what arguments the helper needs and wonders whether the role identifier alone is enough.

It is not. The Get Compliance Role endpoint, `GET /v1/compliance/organizations/{org_uuid}/roles/{role_id}`, has two path parameters, and both are strings. The first, `org_uuid`, is the UUID of the organization. The second, `role_id`, is the ID of the role. Because each one fills a segment of the URL, Tobiah's helper should accept two string arguments and substitute them in order:

```
https://api.anthropic.com/v1/compliance/organizations/$ORG_UUID/roles/$ROLE_ID
```

The organization comes first, after `organizations/`, and the role comes last, after `roles/`. His helper's signature therefore takes the organization UUID and the role ID together.